**I'm new to this. If I trim an old tool result and then send the conversation back to Claude Fable 5.2 with its thinking blocks, what actually happens?**

By default you get a 400 error, wherever the Claude API enforces the preserved-thinking check. That check ties each `thinking` block to the conversation that produced it: the block's `signature` records the top-level `system` prompt, the set of `tools` and all preceding messages. Trimming an old tool result changes one of those messages, so thinking blocks after it no longer match. The request fails, and the same stale block fails again on every later request that replays it. The alternative, having the API drop mismatched blocks, applies only if you opt in.